**Q: I expected the Accounting Email Listener in the claude-agent-sdk-demos email-agent to tag years of old invoices, but nothing got the 'finance' label. Is it broken?**

Probably not: the search time window defaults to the last 7 days, so years-old mail falls outside it. When the Python listener labels nothing, go through three checks:

1. See whether the emails actually contain the keywords it looks for, which are in the `ACCOUNTING_KEYWORDS` list in `accounting_email_listener.py`.
2. Verify the Gmail API permissions.
3. Compare the dates of the emails with the search time window.